**`clear_tool_inputs`**

`clear_tool_inputs` is an option on the `clear_tool_uses` edit, part of context editing on the Claude API (beta `context-management-2025-06-27`). The `clear_tool_uses` edit removes older tool results from the conversation and leaves a short placeholder for each. Setting `clear_tool_inputs` widens what is removed: the input parameters of the tool call are dropped as well, in addition to the result that the call produced.